# Questions and answers: proportion in the nda-review skill

These questions concern the nda-review skill in Anthropic's commercial-legal plugin, published in the repository anthropics/claude-for-legal, which triages inbound NDAs against a team's playbook of negotiating positions.

**Why not swap in the team's own clause whenever the counterparty's differs?**
The skill regards that as an aggressive move. In its account, wholesale replacement tells the other side "we threw out your drafting," obliges them to read the whole clause again, and discards wording of theirs that was fine.

**What is the alternative?**
The skill calls it a surgical redline: striking a word, inserting a phrase or restructuring a subclause. The message this sends is "we have specific asks," and the skill holds that such markup is quicker to read, understand and accept.

**Is replacing a full clause ever allowed?**
It is allowed under one condition. The counterparty's text must be so distant from the team's position that a series of small edits would be harder to follow than a fresh draft. Claude is then told to disclose the replacement in the transmittal, the message that accompanies the redline. The skill's example reads: "We've replaced §8.2 rather than marking it up because the changes were extensive. Happy to walk you through the delta."

**How does the choice affect the client?**
According to the skill, surgical markup leads a client to trust that the reviewer read carefully, while a wholesale replacement leaves the client wondering whether the reviewer read at all.

**What happens when there is nothing to mark up?**
The "Clean NDA rule" applies to an NDA that passes all checks with no flags. Its Executive Summary should say only "No red flags identified. Route for signature per standard process." A lengthy report is ruled out.